Measuring extracted entities takes a list of correct answers and a way to treat "the Moon" and "Moon" as one hit. Hand-written labels in `sample_triples.json` supply the answers, while `alias_map.json` supplies the name normalization. Both ship with "Knowledge graph construction with Claude", a Python guide in the Claude Cookbook dated March 23, 2026. Its loader works from two launch locations, the notebook's own directory and the repository root, because it tries `data/` first and a longer path second:

```python
from pathlib import Path

data_dir = Path("data")
if not data_dir.exists():
    data_dir = Path("capabilities/knowledge_graph/data")
```